**Q: I'm budgeting for Claude Enterprise. I multiplied the seat price by our headcount, so that's our total cost, right?**

That figure is only part of it. Claude Enterprise pricing works differently from Team plan pricing: the seat fee pays for access to the platform and includes no usage at all. Every token your team uses in Chat, Claude Code, or Cowork is billed separately at standard API rates, on top of the seat cost, according to what people actually consume. Your budget therefore needs two lines, one for seats and one for usage. This describes the single Enterprise seat. Organizations that currently use Chat and Chat + Claude Code seats, or Standard and Premium seats, have information specific to their own plans.